`@Claude connect` is the Slack message that requests a pairing code for Claude Tag, the code used to link a Slack workspace to a Claude organization. It returns a code only to a Slack workspace admin or an Enterprise Grid org admin. Anyone else who sends it receives "Only Slack workspace admins (or Enterprise Grid org admins) can link this workspace to a Claude organization…" in place of the code.